# Mining Playbooks from Incident History: The On-Call Kit's Web-Shop Example

The On-Call Kit is a reference implementation from Anthropic, published in the GitHub repository anthropics/oncall-kit, that puts Claude in a team's incident channel to investigate alerts while a human decides what to do. It is not maintained and does not accept contributions. Its directory `examples/run1-webshop` contains a complete but fictional setup run for a channel named `#checkout-oncall` at an invented web shop, along with the artifacts that the run produced.

The example covers payments and checkout, deliberately not CI. The choice is meant to show that the kit discovers a team's own failure classes rather than assuming those of CI.

Setup proceeds in five phases, numbered from zero: Discover, Mine, Interview, Validate and Install. The example puts the total human time for all five at about 2 hours.

Failure classes emerge in Phase 1, Mine. In the fictional run, 60 days of history yielded 41 resolved incidents. Eight were reserved untouched as holdouts for Phase 3, and 33 were mined. Clustering proposed five classes, which a human then reviewed. The reviewer merged "card declines" and "3DS failures" because they were one upstream pattern, and deleted a migration-era class that cannot recur. Three classes remained: `card-declines`, `webhook-lag` and `checkout-latency`. Six incidents were left uncategorized.

The example states its own point directly: nothing in the run required writing a playbook from scratch. The team's 41 incidents already contained the playbooks, and the kit's job was extraction, review and gating.